**Q: I added `blocked_domains` to `web_search` in Claude Managed Agents, ran a few queries and saw no errors at all. Is the filter being ignored?**

The absence of errors is expected. `web_search` does not raise an error for results outside its domain list. It silently omits them, so the agent receives only the results that the list permits. Judge the filter by which hosts appear in the results, not by counting failures.

`web_fetch` behaves differently. When the agent requests a URL outside that tool's list, it receives an error result: `is_error: true` on the `agent.tool_result` event, with content naming `url_not_allowed`. Keep in mind that the list you added covers `web_search` only, and `web_fetch` needs its own `allowed_domains` or `blocked_domains`.